A private GitHub repository is accepted for the early stages of submitting a plugin to Anthropic's directory. The developer can validate the plugin in the developer portal at claude.ai/directory/manage and submit it while the repository stays private, so review can start before the code is published. The repository must be public before the listing goes live.